**Briefing: questions about the Manatal plugin for Claude**

*Where is it found, and how does it describe itself?*
The plugin appears in the Claude marketplace at claude.com/marketplace/plugins/manatal, where the page carries an "Add to Claude" link. Its tagline reads "Your AI recruiting assistant, inside Manatal". The plugin brings the recruiting data held in Manatal into Claude.

*What can a recruiter do with it?*
Using plain language, a recruiter can look for candidates or add them, set up jobs and review them, and pair candidates with roles that are open.

*What benefit does the listing claim?*
According to the listing, recruiting data within reach lets users move faster on the decisions that matter. It gives a range of examples, running from shortlisting candidates to preparing for meetings to reviewing a pipeline. This is Manatal's description of its own plugin.

*Does it handle records other than candidates and jobs?*
Yes. Among the plugin's tools, which are named operations, four create other kinds of record. An employer comes from `create_employer`, an organization from `create_organization`, a position from `create_position` and a school from `create_school`. Employers and organizations have separate tools, as do positions and jobs, since `create_job` is a tool of its own. The plugin also includes `list_industries`, a tool named for listing industries.